Years of work went into the payment flow of a watch strap retailer's app, and its developer refuses to rebuild it inside a chat window. He needs an assistant that helps pick items and then steps aside.

The shopping agent in Claude for commerce, an open-source reference blueprint, stops at exactly that point. It fills the cart and hands off to the retailer's own checkout. The handoff stages a summary, and the customer confirms that summary in the app; the agent's backend interface has no method that places the order.

If the retailer pays through a hosted checkout, the link takes a route around the model. The retailer's back end returns the checkout URL, and the host renders it for the customer. The URL is never passed through the model, so the agent is not the one writing the link into a reply.